An organization whose proxy inspects TLS should put that proxy's certificate into the WSL distribution before moving to Claude Desktop v20.24353.0. That release, dated 2027-01-05, sent Code sessions running in WSL through the configured proxy, meaning the one specified in either `egressProxyUrl` or `egressProxyPacUrl`.